The terminal is not the only place to run Claude Code. When you want more sessions going, open claude.ai/code and run them in the cloud. A session can also be handed off to the cloud, and the command for that is a single character: `&`. To go the other way and continue a cloud session on your machine, use `claude --teleport`.